**Claude Code on Windows: want Bash denied, PowerShell available. How?**

Set `CLAUDE_CODE_USE_POWERSHELL_TOOL` to `1`. You can do that in your environment or in the `env` block of a settings file:

```json
{
  "env": {
    "CLAUDE_CODE_USE_POWERSHELL_TOOL": "1"
  }
}
```

The variable is needed because, on Windows with Git Bash installed, denying the entire Bash tool also turns off Claude Code's PowerShell tool and leaves Claude with neither. That happens with `--disallowedTools Bash` or with a bare `Bash` or `Bash(*)` deny rule. Once the variable is set, the PowerShell tool stays on alongside your Bash deny rule.